Sign-in succeeds in the browser, yet Chloe's configuration endpoint rejects every request from Claude Desktop with an audience mismatch. She requested only `openid`.

In PKCE mode for a bootstrap server, the endpoint that returns each user's configuration, Claude Desktop sends the OAuth access token as the bearer. The server validates that token's `aud`, so the requested scope must produce an audience it accepts. For Microsoft Entra ID, the scope is `openid offline_access CLIENT_ID/.default`, and `aud` is the client ID. For an Okta custom authorization server, it is `openid offline_access YOUR_API_SCOPE`, and `aud` is that server's audience. A generic OIDC provider needs `openid offline_access` plus the API's resource scope, with a provider-specific `aud`. Chloe should keep `offline_access`, which gives the app a refresh token so it can renew silently between launches.